**Is there an extra fee to connect BioRender to Claude?**

*I handle purchasing for a research group. Before we hook BioRender up to Claude, do I need to budget for an add-on license or a setup charge?*

You don't. Accessing the BioRender integration for Claude requires no additional licensing and no setup fees. Each person needs an active BioRender account and logs in with their BioRender credentials to authenticate the connection, and some workplaces need an admin to turn BioRender on first.

For planning purposes, separate access from usage. Searching through the integration is free on all BioRender plans, but drafting a figure through Claude counts toward the user's BioRender AI usage. BioRender's MCP Server Documentation has more details on access.